Cedar policy files, with the extensions `.cedar` and `.cedarpolicy`, received syntax highlighting in Claude Code 2.1.97, released April 8, 2026. The `/claude-api` skill was updated in that version too, so that it covered Managed Agents alongside the Claude API. The skill update was listed a second time for version 2.1.98 on April 9, 2026.